**Q: I noticed `gitFromCwd: false` when Claude continued my Claude Security scan. My guess is that it's because I was sitting in a different folder from the one being scanned. Correct?**

Yes, together with the scan's mode. The Claude Security plugin's continue-scan recipe tells Claude to hand on `gitFromCwd: false` when two conditions both hold: the `mode` of the scan's `Workflow` call is not `scan`, and `pwd` does not print the call's `scanRoot`, the root folder of the scan. The recipe's reason is that the agents' plain git would otherwise read another folder. A `mode` other than `scan` is the case that follows the `scan-changes.md` recipe rather than `scan-codebase.md`.